**What a 409 means after resending a Claude Tag domain request**

After a timeout or a 5xx response, a client may not know whether its new allow or block entry reached a Claude Tag Bundle. Resending the same request settles the question: a 409 status shows that the entry, called a Bundle Domain, was stored. The endpoint that behaves this way in the beta Claude Tag API is Create Bundle Domain, sent as `POST /v1/organizations/claude_tag/bundles/{bundle_id}/domains`.